**Worked example: checking a model during a move to the Google managed offering**

A team calls `claude-haiku-4-5-20251001` through the Python SDK on Claude Models on Google Cloud (Anthropic managed). They are moving to Claude Models on Google Cloud (Google managed), which Google runs within Agent Platform. Their current client is:

```python
from anthropic import AnthropicGoogleCloud

client = AnthropicGoogleCloud()
```

The replacement takes a project ID and a region, shown here with the global endpoint:

```python
from anthropic import AnthropicVertex

client = AnthropicVertex(project_id="MY_PROJECT_ID", region="global")
```

*How is the model ID written after the move?* For models earlier than Claude 4.6, the hyphen before the snapshot date becomes `@`. The team's ID changes to `claude-haiku-4-5@20251001`.

*Where can they see whether a given region has this model, and when it retires?* Both answers are on a Google Cloud page titled "Anthropic Claude models on Agent Platform" (docs.cloud.google.com/gemini-enterprise-agent-platform/models/partner-models/claude). It lists the Claude models offered region by region, together with retirement dates. The team consults it before settling on a `region` value or considering a newer model.

*Would a newer model change the context window?* On the Google managed offering, Claude 4.6 and later models and Claude Mythos Preview have a 1M-token context window, while other Claude models, including the team's current one, have 200k tokens. Agent Platform also caps request payloads at 30 MB, a limit that large documents or many images can hit before the token limit.

*What else needs review?* The team's Messages API calls stay the same apart from model IDs and unsupported features. They search their code for features that the Google managed offering lacks, such as the Files API, the Message Batches API and the Models API, and then run a test request.